**Q: I see two similarly named APIs for usage numbers. Do they need different credentials, and what separates them? We're on the Claude Console.**

One credential covers both. A Console Admin API key, the organization-owned key for managing a Claude Console organization, can call either API, and there are no scopes to set for it.

| API | What it reports | Status |
| --- | --- | --- |
| Usage and Cost Analytics API | Token usage and cost | Not marked legacy |
| Usage and Cost API | Usage and cost | Legacy |

The word "Analytics" tells the names apart. The API without it, the Usage and Cost API, is the one that carries the legacy label.